Chatting in a language other than English is possible with Claude, though results depend on how common the language is. Many widely used languages get good performance, less common languages get some ability, and English is where the training is extensive. Programming languages are another area that Claude knows extensively. For someone who wants to choose a preferred language, that option is found in Claude's settings.